**The six grader types of `claude plugin eval`**

`claude plugin eval`, the Claude Code command that scores a plugin against test cases, offers six grader types: `regex`, `tool_used`, `tool_order`, `file_exists`, `llm` and `baseline`. The first four are computed from the run's transcript and files, so they cost nothing. The last two, `llm` and `baseline`, call a judge model (a second model that delivers the verdict), and each such call adds to the run's cost. Custom-code graders do not exist, so every check has to be expressed as one of these six types.